Lucas writes skills for a marketing team's agent. He measured the whole metadata header of one skill with his own counter, then found that the agent reports a smaller number for that skill. He is ready to file a bug.

The smaller figure can be expected. In the TypeScript Agent SDK's `getContextUsage()` response, `skills.skillFrontmatter` attributes the tokens of the skill listing to each included skill. Each count measures the skill's listing entry as Claude Code actually sends it, and that entry can be shorter than the skill's full frontmatter, which is the header Lucas measured. To learn what each skill's listing entry costs, he should read the reported `tokens`. The `skills` field is optional, so his code guards for it.

```typescript
// q is the Query object that query() returned
const usage = await q.getContextUsage();
for (const s of usage.skills?.skillFrontmatter ?? []) {
  console.log(s.name, s.tokens);
}
```